**Auto-fix** is a pull request option in the Code tab of the Claude Desktop app that has Claude fix failing CI checks. You turn it on from the **⋯** menu beside the pull request's title in the **Changes** card. In a local, SSH, or WSL session, Claude also addresses new review comments that someone other than you leaves. That applies only when the comment's author has push access to the repository or is a GitHub App.